A dashboard that shows which recurring agent jobs are active can be kept current by push rather than by polling. Claude Managed Agents (beta) sends a webhook for every lifecycle change of a scheduled deployment, covering pauses, unpauses and archives. To find these webhooks among the supported event types, look at the Deployment events tab.